Five typical uses are associated with Claude Opus 5.6 (`claude-opus-5-6` on the Claude API):

- autonomous coding agents that run for multiple hours
- large-scale refactoring
- complex systems engineering
- vision-heavy workflows
- computer use

Input and output are not symmetric on this model. A request to Claude Opus 5.6 can carry text and images, while the response consists of text only. A vision-heavy workflow therefore means sending images in and getting written results back.